**Same status on four platforms**

Moving an agent project from Amazon Bedrock to the Claude API does not change the feature's status, since both list it as beta. So do Claude Platform on AWS and Claude Models on Google Cloud (Anthropic managed). Eligibility for zero data retention (ZDR) is absent as well, unless the deployment is self-hosted Managed Agents under Legacy ZDR. The feature with these terms is Claude Managed Agents, and `managed-agents-2026-04-01` is the value of its beta header.